**Which outcome `result` values in Managed Agents are final? I don't want to treat an outcome as done too early.**

Four are terminal: `satisfied`, `max_iterations_reached`, `failed` and `interrupted`. The other three mean the outcome is still open. `pending` applies before the agent begins work, `running` while it is producing or revising, and `evaluating` while the grader scores the work.

The `completed_at` field on the same entry gives you a second signal. It stays null through `pending`, `running` and `evaluating`, then holds the date-time at which the outcome reached a terminal result. Both fields live on entries of `outcome_evaluations`, the array in the beta Managed Agents session object that tracks each `define_outcome` event. Bear in mind that terminal does not equal successful, since `failed` and `interrupted` are terminal too.